"I blocked that tag, so why did Claude just name the file?" asks Priya, an Owner reviewing a colleague's chat. Claude had listed a SharePoint folder, and a restricted budget appeared in the list.

This is expected behavior for sensitivity label blocking, in beta for Claude Enterprise plans, which keeps Claude from working with content that has chosen Microsoft Purview sensitivity labels. In the Microsoft 365 connector, a SharePoint or OneDrive folder listing still shows files with a blocked label by name. Claude can't open them.

Search works differently. When Claude searches SharePoint and OneDrive, or a whole mailbox, blocked files and emails are left out when Microsoft's search index holds the label. Until the index has it, a search can still return a blocked file's name. Priya should expect names to be visible to Claude in both cases.